**Migration memo: what happens to thinking when an assistant moves to Claude Managed Agents**

Our research assistant calls Claude Opus 5.6 through the Messages API today, and we plan to rebuild it as an agent in Claude Managed Agents. Thinking, the reasoning Claude does before it writes an answer, is handled differently in the two products, so three parts of the code need attention.

**1. The request setting has no counterpart.** The current Python calls pass this argument:

```python
thinking={"type": "adaptive", "display": "summarized"}
```

An agent definition in Managed Agents has no `thinking` field, so there is nowhere to copy this value. Managed Agents sets the thinking configuration itself and keeps thinking on at all times. We cannot ship an agent with thinking disabled.

**2. Tuning moves to effort.** Effort is the control for how readily and how deeply Claude thinks. In Managed Agents it is set on the agent's model, and it is the setting to change when the agent reasons more or less than we want.

**3. The reasoning panel loses its input.** On the Messages API, `"display": "summarized"` fills the `thinking` field of every thinking block with a readable summary. We show that summary to users, and we read it ourselves when a prompt needs debugging. A Managed Agents session reports thinking through a session event named `agent.thinking`, and that event has no text. It tells the interface that thinking took place, but it holds no words to put in a panel.

**Action items.** Drop the `thinking` argument from the porting list, choose an effort setting for the agent's model, and turn the reasoning panel into a plain indicator driven by `agent.thinking`.